**Q: I expect the company research task in Anthropic's initiating-coverage skill does a full line-by-line pull of the financial statements. Is that so?**

No. Task 1 (Company Research) of the initiating-coverage skill, in the equity-research plugin of anthropics/financial-services, takes only high-level financial metrics from the prose of the 10-K annual report, "not detailed extraction." Its list of key information is broader than financials. It covers founding date, headquarters and employee count; revenue size and growth trajectory, if available; product portfolio and pricing; and customer segments and case studies. It also captures management backgrounds and track records, the competitive landscape and market share, industry trends and growth drivers, and regulatory considerations.